"Something keeps killing my agent's container," writes the author of a stargazing-night planner in her notes. She recorded a container after the agent's reply, came back several minutes later, and found it gone. She is now considering a loop that pings the agent to keep it alive.

On the Docker Compose development stack of self-hosted Claude Managed Agents, this is the normal life cycle. A session, her ongoing conversation with the agent, is not tied to one sandbox container from start to finish. Roughly a minute after a turn ends, the container exits. When she sends the session its next message, a new container starts, so no keep-alive loop is needed to continue the conversation.

She can see the pattern by sending a message and running this while the agent answers:

```bash
docker ps --filter label=cma-server.sandbox
```